Before a custom iOS video app can be built on Zoom's Video SDK, three things have to be in place. The app must handle permissions for camera and mic, some backend service must exist to generate the tokens used to join sessions, and the Video SDK binary must be integrated into the iOS project. These are the prerequisites named by the iOS Video SDK skill of the Zoom plugin, a partner-built plugin for Claude.